**Skills-directory plugins and the `Not loaded` row in Claude Code**

A skills-directory plugin, one under `~/.claude/skills/` or `.claude/skills/`, gives way in a Claude Code terminal session to a session-only plugin or an installed marketplace plugin with the same manifest name. When a session-only plugin replaces it, the `/plugin` **Errors** tab has this row:

```
Not loaded — the name "<name>" is already taken by a session-only plugin (--plugin-dir / --plugin-url), which takes precedence
```

When an installed marketplace plugin replaces it, the same `Not loaded` row names the installed plugin.